SEP-2106, the Model Context Protocol (MCP) proposal created 2026-01-06 and now Final, aims for generic JSON Schema validation libraries to work without MCP-specific customization. Removing artificial restrictions on tool schemas lets developers reuse the JSON Schema knowledge and tooling they already have. It also aligns MCP with industry standards such as OpenAPI 3.1, which uses JSON Schema 2020-12.